**Restarting a watch from a background or plan mode session**

A Claude Code session running in the background isn't where you restart a watch, the pull request follow-up that `/ship` or `/steward` begins. Start `claude` in a new terminal, in the checkout that holds the branch, and enter the command shown in the `Stopped watching` line; this is the fix for the reason `this session runs in the background`. Plan mode takes fewer steps: exit it, then enter the command from that same line. Its reason reads `this session is in plan mode`.